An animal shelter's reporting script has Claude plot adoptions by month. It already pulls file IDs out of the code execution tool's results, but it saves everything as `download.bin`, and volunteers have to guess the extension.

The Files API provides both the name and the content of a file that Claude generated in the sandbox. With the Python SDK, each ID takes three calls. `client.files.retrieve_metadata(file_id)` returns metadata that includes `filename`. `client.files.download(file_id)` fetches the content. Calling `write_to_file` on that content, with the filename as its argument, saves it locally.

```python
from anthropic import Anthropic

client = Anthropic()

def save_files(file_ids: list[str]) -> None:
    for file_id in file_ids:
        file_metadata = client.files.retrieve_metadata(file_id)
        file_content = client.files.download(file_id)
        file_content.write_to_file(file_metadata.filename)
        print(f"Downloaded: {file_metadata.filename}")
```

The IDs passed in are the `file_id` values found in the response's `bash_code_execution_result` content.